Sailors get a morning weather briefing from an app built on the Claude API, and its developer has been tweaking the prompt one phrase at a time. Each tweak moves the eval score a point up or down. She keeps the ups and reverts the downs, yet the briefings never improve.

Hill-climbing on an eval (change the app, rerun a fixed eval, keep or revert) depends on the noise floor, the amount the score moves by chance. When a change's effect is smaller than that floor, luck largely decides whether it is kept or reverted. She should spend a round only on a change whose effect can clear the floor. If her remaining fixes are smaller than that, she can lower the floor itself by running more reps (repeat runs of each case) or by adding more cases.